A SQL-writing assistant is halfway through a model migration: new customers are on Claude Opus 5.5, and older accounts still use Claude Opus 4.8. A reviewer flags a pull request that deletes the line adding `fast-mode-2026-02-01` to every request, asking whether it is safe for both groups.

It is safe for only one. As of October 15, 2026, fast mode was out of research preview for Claude Opus 5.5, and its requests no longer required that beta header. Sending it anyway kept working. Fast mode for Claude Opus 4.8 and Claude Opus 5 stayed in research preview, and fast mode requests to those models had to keep the header.

The team can leave the line in place for all requests, or drop the header only when the model is Claude Opus 5.5.